**I set `CLAUDE_CODE_IDLE_COMPACT_MIN_TOKENS=0` thinking it would disable idle compaction in Claude Code. Was that wrong?**

Yes, that variable isn't an off switch. It sets the context size, in tokens, at which idle compaction applies to a conversation, with a default of `200000`. Only positive whole numbers are accepted, so your `0` is ignored. The lowest threshold is `100000`, and a smaller positive value such as `50000` gets raised to it. The variable requires Claude Code v2.1.290 or later.

```bash
export CLAUDE_CODE_IDLE_COMPACT_MIN_TOKENS=150000
claude
```

Idle compaction is enabled by default for conversations that meet its conditions. To disable it, set `idleCompaction` to `false`.